# Creating an Agent in Claude Managed Agents

An agent in Claude Managed Agents is created through the Claude API with a `POST` request to `/v1/agents`, the endpoint named Create Agent. The endpoint is in beta, and every request must carry the value `managed-agents-2026-04-01` in the `anthropic-beta` header. Two further headers are accepted, `anthropic-version` and `anthropic-workspace-id`. Both take a string and both are optional.

Two body parameters are required. The first is `name`, a human-readable label for the agent that runs from 1 to 256 characters. The second is `model`, which identifies the model that powers the agent. A `description` of what the agent does may be added and can hold up to 2048 characters.

A minimal request looks like this:

```http
POST /v1/agents
anthropic-beta: managed-agents-2026-04-01

{
  "name": "Release notes writer",
  "model": "claude-opus-5-5"
}
```

The `model` parameter has two forms. In the request above it is a plain model string. When more control over the model is needed, the same parameter takes a `model_config` object instead. That object must contain `id`, which names the model, and may contain `effort`, `inference_geo` and `speed`:

```json
{
  "name": "Release notes writer",
  "description": "Drafts release notes from a list of merged changes.",
  "model": {"id": "claude-opus-5-5", "effort": "medium"}
}
```

In both bodies the key is `model`. Only its value changes, from a string to an object, and the model string moves into the object's `id` field.